An on-call operator on Claude Platform on AWS might need to find a message batch and stop it, with no power to remove batches. AWS IAM can express that split. Finding the batch through `GET /v1/messages/batches` requires `ListBatchInferences`, and stopping it through `POST /v1/messages/batches/{id}/cancel` requires `CancelBatchInference`. Removal uses `DELETE /v1/messages/batches/{id}`, so the operator's policy leaves out the action for that route, `DeleteBatchInference`.